**Q: Is there a way to make Claude quit generating the moment a certain word or marker shows up? I've been trimming the text afterward.**

Stop sequences do this. A stop sequence is a string that ends the response, and you send a list of them with the request in the `stop_sequences` parameter. As the Claude Academy course on Claude with Google Cloud's Vertex AI describes it, when Claude generates any string in the list, it stops immediately and returns whatever it has produced up to that point. In Python, the course's `chat` helper passes the list on to `client.messages.create`, so a call looks like this:

```python
answer = chat(messages, stop_sequences=["5"])
```

Because the parameter is a list, any one of its strings is enough to end generation.